**Looking up one agent run, workspace or channel**

Noor supports several internal teams. One asks what a single agent run consumed, another asks about its Slack channel, and she has been downloading everything and searching by hand. The Claude API's beta endpoint `GET /v1/organizations/analytics/usage` has a filter and a matching `group_by[]` value for each case:

| Filter | Selects | `group_by[]` value |
|---|---|---|
| `session_ids[]` | Claude Managed Agents sessions (`sesn_...`) | `session_id` |
| `user_profile_ids[]` | user profiles (`uprof_...`) | `user_profile_id` |
| `workspace_ids[]` | workspaces (`wrkspc_...`) | `workspace_id` |
| `slack_channel_ids[]` | usage originating from Slack channels | `slack_channel_id` |

Each filter takes up to 100 items, and grouping breaks out values per item:

```
GET /v1/organizations/analytics/usage?starting_at=2026-06-01T00:00:00Z&session_ids[]=sesn_...&group_by[]=session_id
```

Noor needs the `read:analytics` scope or an Admin API key. Organizations with HIPAA readiness enabled get a 400 error.